**Can I point a Slack channel at an environment that someone archived? The ID still exists. Claude Tag API.**

No. `settings.environment_id` has to name an active environment. If it names an archived one, the Claude Tag API rejects the request with status `400` and the code `environment_archived`:

```text
settings.environment_id: the environment is archived
```

Replace the value with the ID of an active environment and send the request again. A different code, `environment_not_found` with status `404`, appears when the setting names no environment or runner pool that your organization can use. The Claude Tag API is in beta, is available to Claude Enterprise organizations only, and needs the header `anthropic-beta: experimental-claude-tag-2026-10-21`.